**How little is needed to match all traffic to a host in Claude Tag**

Covering a host on any port, with any method and at any path needs no extra fields when the goal is to refuse requests. In the Claude Tag API, a beta for Claude Enterprise organizations, a block entry added to a Bundle starts out that wide. An administrator who means to block only one port or one part of a site has to narrow the entry on purpose. The breadth comes from the block defaults of `ports`, `methods` and `path_patterns`, which apply whenever `match` holds only `hosts`.